**Q: When the Anthropic API rejects a request from my Rust MCP client, will I see why, or only a status code?**

You see both the status and the explanation the API sent. In the Rust version of the Model Context Protocol (MCP) "Build an MCP client" tutorial, the `request_model` method records the HTTP status, reads the body as text, and only then checks for success:

```rust
let status = response.status();
let body = response
    .text()
    .await
    .context("Unable to read the Anthropic response")?;
if !status.is_success() {
    bail!("Anthropic request failed with {status}: {body}");
}
```

Any non-success status from the Messages API turns into an error whose message contains the status followed by the full response body. If the body itself cannot be read, the method fails earlier with `Unable to read the Anthropic response`.